**An accumulator helper in the Anthropic Python SDK's stream**

An accumulator helper, where an Anthropic SDK provides one, joins the `partial_json` fragments of a streamed tool call into the full input. Application code can then react to fragments without assembling them. In this Anthropic Python SDK loop, run inside `with client.messages.stream(...) as stream:`, the code prints each fragment and takes the assembled input from the final message:

```python
for event in stream:
    if event.type == "input_json":
        print(event.partial_json, end="", flush=True)
final_message = stream.get_final_message()
```

Manual accumulation is for an SDK that has no helper, or for a developer who wants full control over how the input is put together.